# Worked example: a Team member requests a connector from Claude Code

Priya belongs to an organization on the claude.ai Team plan and can't add connectors herself. In her organization, as on any Team or Enterprise plan, an Owner can add connectors (remote MCP servers on claude.ai) and members connect them. She runs Claude Code v2.1.332, the minimum for `--web` on her plan, logged in with claude.ai, on a remote machine over SSH.

**First attempt.**

```bash
claude mcp add --web <name> <url>
```

Claude Code checks her address against the organization's connectors and the connector directory. No browser opens over SSH, so she copies the printed link to her laptop and confirms that claude.ai is signed in to the same account and organization the command displayed.

The address turns out to be a verified directory listing that her organization hasn't added. claude.ai offers a **Request** button; it can instead show a note about who is able to add the connector. A colleague with permission to add connectors could add and connect it from the listing. Priya clicks **Request**, though asking an Owner would also do. Her terminal is still waiting, so she presses Enter, and the command ends with `claude.ai doesn't list`.

**Second attempt.** After an Owner adds the connector, she runs the same command. The address now matches an organization connector, so she signs in on the linked page. Connecting it at claude.ai/customize/connectors is the alternative.

The command is checking claude.ai during this time and exits by itself when the connection is made. She could press Enter for an immediate check. Had she needed more than the 10-minute maximum wait, she would have finished on claude.ai and run the command once more.